**Validating an external key from Go**

Validation of an external key has its own endpoint: the key's path with /validate appended, called with POST, which gives /v1/organizations/external_keys/{external_key_id}/validate. The response has a dedicated Go type, `*anthropic.OrganizationExternalKeyValidateResponse`, not the `*anthropic.ExternalKey` that fetching a key returns. In the Anthropic Go SDK (anthropic-sdk-go), passing a context and the key's ID to `client.Organization.ExternalKeys.Validate` makes this request.

```go
// Signature
client.Organization.ExternalKeys.Validate(ctx context.Context, externalKeyID string) (*anthropic.OrganizationExternalKeyValidateResponse, error)
```